**Is there an Anthropic session I can watch on how lawyers use Claude? I run a small in-house team and can't make live events.**

Yes. Anthropic offers a webinar titled "Claude for Legal teams," and it is available on demand, so you don't need to attend at a set time. The session centers on Claude Cowork and shows how both in-house legal teams and law firms are using it. The areas it covers are contract review, drafting and day-to-day document work. Three Anthropic staff members are the featured speakers: Maggie Russo from Applied AI, Mark Pike, Legal Counsel, and Grace Stewart from GTM.